Undocumented claims in a Claude Tag identity token, such as extras that Anthropic uses internally for audit, are not for verifiers to act on. Anthropic may also add new claims to the token over time. A gateway or authorization server receiving tokens through Federated agent access must ignore any claim it doesn't recognize, must never let such a claim drive an authorization decision, and must never count on an undocumented claim being present.